The dcf-model skill, which Anthropic publishes in the anthropics/financial-services GitHub repository for building discounted cash flow models in Excel, requires a cell comment on every hardcoded value. The comment follows a fixed format:

```
Source: [System/Document], [Date], [Reference], [URL if applicable]
```

The skill's examples cover stock price, shares outstanding, historical revenue, beta and consensus estimates. Shares outstanding, for instance, is annotated "Source: 10-K FY2024 Page 45 Note 12", and beta is annotated "Source: Market data script 2025-10-12 5-year monthly beta".